**Supported, limited or Enterprise-only?**

Three levels of availability turn up when async tools on the Claude Messages API meet four other features. Adding or withdrawing a tool partway through a conversation falls under plain support, through mid-conversation tool changes. Two features come with limits that a design has to account for: server-side fallback and message threads. The last is restricted by customer type, since only a Claude Enterprise organization can use inference hooks.